**If I run the catalog check in Store Manager for Horoshop by MakeBox, it just looks and doesn't edit my products, right?**

That's right. The `check-catalog` skill in Store Manager for Horoshop by MakeBox is described in its Claude marketplace listing as auditing a Horoshop (Хорошоп) catalog without changing it. It looks for problems such as products that have no photos, description or SEO, wrong old prices and discounts, zero prices, and sold-out products that are still shown. Editing belongs to a different skill in the plugin, `manage-catalog`, which finds and edits products and categories, and the listing says the seller approves every change.